# Get Project Tag Key (Claude Admin API, beta)

Get Project Tag Key is an endpoint of the Claude API's Admin API for project tags. Its route is:

```
GET /v1/organizations/apps/project_tag_keys/{project_tag_key_id}
```

Each call fetches exactly one project tag key, meaning a tag key that the organization defined in claude.ai, identified by the ID placed in the path. The project tags Admin API is in beta for eligible Claude Enterprise organizations. Calls need an organization-level Admin API key with the `read:project_tags` scope and the `anthropic-beta: ce-project-tags-2026-10-09` header.